**Q: How much can the leads of the Skills Over MCP group decide by themselves? I figured they controlled everything, including who joins and what the group takes on.**

Their independent authority is narrower than that. In the Skills Over MCP Working Group (WG) of the Model Context Protocol (MCP), the WG Leads act autonomously on three things: meeting logistics and scheduling, prioritizing proposals within the group, and triaging or closing in-scope SEPs (MCP's numbered proposals). SEP triage and closure must come with a documented rationale.

The two matters you mention are handled differently. Expanding the group's scope requires Core Maintainer approval, and new WG Members are approved by WG Member sponsors. Technical design within scope isn't a leads-only call either, since it is decided by WG consensus.